**Describing a document to Claude without making the description citable**

Background about a document sometimes belongs in the request but should never show up as a cited passage. With citations in the Claude API, putting that background among the text blocks of a custom content document would turn it into a citable chunk. The place for it is the `context` field, which is not cited from. It sits on the `document` block beside `source`, `citations` and the `title` field that names the document.

```json
{
  "type": "document",
  "source": {
    "type": "content",
    "content": [{"type": "text", "text": "Second chunk"}]
  },
  "title": "My Document",
  "context": "This is a trustworthy document.",
  "citations": {"enabled": true}
}
```